A nonprofit team whose everyday work lives in Gmail, Google Drive, Microsoft 365, Slack, Asana or HubSpot can connect those tools to Claude, alongside the sector-specific Benevity, Blackbaud and Candid connectors. To see the full list available to Claude for nonprofits users, the place to look is the connector directory.